**Two ways a continuation loop stops**

Code that keeps asking the Claude Messages API for more of a cut-off answer needs exits. The early exit comes when a response is no longer cut off by the token limit, tested as `response.stop_reason != "max_tokens"`. The other is a ceiling on requests, here three calls of 4096 tokens each, named `max_attempts`. Text may be lost when the Resumable Messages beta is enabled. Using the Anthropic Python SDK:

```python
max_attempts = 3
full_response = ""
messages = [{"role": "user", "content": prompt}]

for _ in range(max_attempts):
    response = client.messages.create(
        model="claude-opus-5-6", messages=messages, max_tokens=4096
    )
    full_response += next(
        (block.text for block in response.content if block.type == "text"), ""
    )
    if response.stop_reason != "max_tokens":
        break
    messages = [
        {"role": "user", "content": prompt},
        {"role": "assistant", "content": full_response},
        {"role": "user", "content": "Please continue from where you left off."},
    ]
```